Two engineers at a real-estate listings site disagree about who should operate the Claude models behind their property-description writer, Anthropic or Google. They agree to each get one call working and compare notes, and they wonder whether a single tutorial covers both.

Each offering has its own getting-started guide, and both guides walk through making a first request:

- Claude Models on Google Cloud (Anthropic managed), where Anthropic operates the Claude API: https://platform.claude.com/docs/en/build-with-claude/claude-models-on-google-cloud/anthropic-managed. It begins with setting up the account.
- Claude Models on Google Cloud (Google managed), where Google operates Claude models as part of Agent Platform: https://platform.claude.com/docs/en/build-with-claude/claude-models-on-google-cloud/google-managed. It begins with installing an SDK.

Each engineer follows only the matching guide, since the requests differ. The Anthropic managed offering takes `model` in the request body with an `anthropic-version` header. The Google managed offering takes `model` in the URL with `anthropic_version` in the body.